**We deploy often. If a release adds a beta header while some Claude turns are paused, can the new code resume them?**

Only if it sends the original headers for those turns. Resumable Messages (beta) requires the beta headers to stay the same across the requests of a turn. The same goes for the user profile, the complete blocks, and every field outside the short set that may change, such as `max_tokens` and `stream`. The resuming request adds the appended blocks and the resumption token. The exceptions are the latest `container` ID and the specific changes allowed when Resumable Messages is combined with other features or with refusals and fallback. Store each turn's headers along with its token.